Someone who wants to ask Claude about Ableton Live, Push, Move, Note, Cloud, Link or Max for Live can add a plugin that Ableton made for those questions. Although Ableton built it, the plugin's listing describes it as an experimental prototype rather than an official Ableton product. It appears in the Claude marketplace under the name Ableton Knowledge, with the tagline "Ask Claude about Ableton products".